**Q: What pattern do I use so that my logging hook isn't limited to particular tools? Claude Agent SDK.**

Use no pattern at all. The matcher, which the Claude Agent SDK tests against the tool name, is optional. When you omit it, the callback is triggered without filtering by tool name. In Python, pass only `hooks`:

```python
options = ClaudeAgentOptions(
    hooks={
        "PreToolUse": [
            HookMatcher(hooks=[global_logger]),
        ]
    }
)
```

In TypeScript, the equivalent entry is `{ hooks: [globalLogger] }` in the `PreToolUse` array. The names `global_logger` and `globalLogger` stand for a callback that you define. Since the entry is registered under `PreToolUse`, the logger runs before tool calls, whichever tool is being called.